**Q: In the Claude Code VS Code extension, can I sign out, copy a reply, or stop a shell running in the background? I thought those were missing.**

All three arrived in the extension with Claude Code 2.1.277 (September 18, 2026):

- **Signing out:** the panel menu gained a Sign out row, and `/logout` joined the typed command menu.
- **Copying:** responses gained a Copy response button, and you can also type `/copy`.
- **Stopping tasks:** background shells and other running tasks were added to the agent map, each with a Stop. Typing `/tasks` opens the map.

To end a background shell, type `/tasks`, find the shell in the agent map, and use its Stop.